**Checking whether your session can get background summaries**

Three questions tell you whether Claude Code can prepare a compaction summary in the background for your session. Are you on a Pro, Max, Ultra, or Team plan? Is the session an interactive terminal session, a background session, or a local, SSH, or WSL session in the desktop app? Can Claude Code fetch feature flags from Anthropic? All three are conditions for precompute compaction, the feature that writes the summary early so automatic compaction involves less waiting.